**Decision Guide: Update, Archive or Delete a Memory Store**

A memory store in Claude Managed Agents (public beta) is a workspace-level collection of text documents that agents carry between sessions. After `create`, five store operations are available: `retrieve`, `update`, `list`, `delete` and `archive`.

**You need to find a store.** Use `retrieve` for a single store and `list` for several. The `list` call can be narrowed by creation time with `created_at_gte` and `created_at_lte`, and it accepts `include_archived` for archived stores.

**You need to change the store.** Use `update`, and do it before archiving, since an archived store can't be updated.

**You want to retire the store but keep its contents readable.** Use `archive`, after confirming that you won't want it back, because archiving is one-way. Its effects are:

- New sessions can't attach the store.
- Memories in it can't be created or updated.
- Sessions that already have it attached keep the attachment, but their new memory writes are rejected.

**You archived it and cleanup remains.** Through the API, an archived store still permits reading memories, deleting memories, redacting past memory versions and deleting the store. A memory version is the immutable snapshot produced by each change to a memory.

**You discover a secret in the store.** Archiving is not the remedy. The fix for a written credential is to delete the memory that holds it and redact the versions affected. Both operations remain allowed after archiving, so a leak found in an archived store can still be cleaned up.

**You have no further use for the store.** Use `delete`, which works on archived stores too.